To start a Zoom meeting from a React Native app, the Zoom plugin in Anthropic's knowledge-work-plugins repository on GitHub shows a three-step pattern for the Zoom Meeting SDK. The app first imports a hook from the package `@zoom/meetingsdk-react-native`, next obtains an instance from it, and finally awaits a call that passes a user name, a meeting number and a token. The hook is `useZoom` and the call is `zoom.startMeeting`.

```tsx
import { useZoom } from '@zoom/meetingsdk-react-native';

const zoom = useZoom();

await zoom.startMeeting({
  userName: 'host-name',
  meetingNumber: '123456789',
  zoomAccessToken: '<ZAK>',
});
```

The strings `'host-name'`, `'123456789'` and `'<ZAK>'` stand in for real values.